A two-person team that sells an AI meeting-notes tool is retiring an old edition whose customers pay for their own Claude usage. One founder assumes she can remove it quietly and restore it if anyone complains.

On Claude Platform, that edition runs through a Linked billing app, part of the Claude Platform OAuth beta, which lets a product bill Claude API requests to a customer's linked organization. Deleting the app in the Claude Console is permanent and unlinks every customer. Requests that bill a customer get refused, all of the app's OAuth tokens are revoked, and its client ID no longer works.

Anthropic sends no email to the app's customers about the deletion, so warning them is the developer's job. The founder should tell customers first and delete afterward, knowing there is no way to undo it.